**Onboarding prerequisites in riv2025-long-horizon-coding-agent-demo**

The onboarding flow in the CLAUDE.md of Anthropic's archived riv2025-long-horizon-coding-agent-demo repository opens with a prerequisite check. Claude Code is told to run these version commands and report which tools are ready:

```bash
aws --version        # AWS CLI v2
docker --version     # Docker
cdk --version        # AWS CDK
gh --version         # GitHub CLI
node --version       # Node.js 18+
```

If a tool is missing, Claude Code should tell the user what to install before continuing. The second step is a question: "Would you like to deploy the Canopy demo app, or create a new project?" Deploying Canopy is Path A, and creating a new project is Path B.